Go powers the backend of a parking-garage operator, Java runs its billing service, and both teams define agents from one shared JSON example. A reviewer wants a short reference for how each language spells the fields that attach expertise to an agent.

In Claude Managed Agents (beta), each entry of an agent's `skills` array has three fields. `type` is `anthropic` for a pre-built skill or `custom` for a workspace-authored one. `skill_id` is a short name such as `xlsx` or a `skill_*` ID. `version` is optional and defaults to `latest`.

```json
{"type": "custom", "skill_id": "skill_01AbCdEfGhIjKlMnOpQrStUv", "version": "latest"}
```

The Go SDK, like the C# SDK, names these `Type`, `SkillID`, and `Version`, inside an array called `Skills`. The Java SDK writes the identifier as `skillId`. PHP differs from Java only in capitalization of that field, using `skillID`.